**Q: What kinds of changes can I make with `/ip-legal:portfolio --update`?**

The portfolio skill, part of the ip-legal plugin in Anthropic's claude-for-legal GitHub repository, calls this Mode 4 and gives it three sub-modes. A manual update records a filing that you report, such as "We filed the §8 for TM-US-001 on March 4, specimen attached." A sync pulls the latest docket from a connected IP management system, such as Anaqua or CPA Global, and reconciles it with the skill's register of assets and deadlines. A status change alters the state of an asset itself, as in "Mark TM-US-004 as abandoned." All three start from the same command:

```
/ip-legal:portfolio --update
```